**Annotated trace: two token exchanges for two Claude workspaces**

Suppose a batch job has to call the Claude API first in one workspace and then in another, authenticating through Workload Identity Federation (WIF). WIF turns an OIDC JWT from your identity provider into a short-lived Anthropic token.

*First exchange.* The job sends an RFC 7523 `jwt-bearer` grant as JSON:

```http
POST /v1/oauth/token

{
  "grant_type": "urn:ietf:params:oauth:grant-type:jwt-bearer",
  "assertion": "eyJhbGciOiJSUzI1NiIs...",
  "federation_rule_id": "fdrl_...",
  "organization_id": "<organization UUID>",
  "workspace_id": "wrkspc_..."
}
```

The first four fields must be in every request, and `grant_type` never changes. The fifth names the workspace for this token.

*The reply.* A standard OAuth 2.0 token response (RFC 6749 §5.1) comes back with four fields:

- `access_token` is a string that begins `sk-ant-oat01-...`.
- `token_type` is always `Bearer`.
- `expires_in` is an integer, the seconds left before the token expires.
- `scope` is the OAuth scope that the matched federation rule grants.

The job then attaches the token to its API calls as `Authorization: Bearer <token>`.

*Second exchange.* The token in hand is scoped to the first workspace, so moving to the second one takes a fresh exchange that carries the other `wrkspc_...` ID. The same holds when the Anthropic SDK builds the request from environment variables: the token is scoped to the workspace that `ANTHROPIC_WORKSPACE_ID` names at exchange time, and switching workspaces means exchanging again.

If the second workspace is the organization's Default Workspace, the literal `default` works in either the field or the variable. It is deprecated, and the workspace's `wrkspc_...` ID is the form to use.